**Q: I want an alert within minutes of an Anthropic reviewer opening one of our Claude messages. Can Access Transparency drive that?**

It can't promise minutes. Access Transparency delivers `anthropic_access` and `cmek_preserve` events to your Compliance API Activity Feed within 2 business days of the access or preservation they record, and it is not a real-time alerting channel. These events also don't follow the feed's usual 1-minute indexing lag. Configure SIEM alerts and scheduled exports with a 2-business-day lookback window. If you poll by `created_at`, the time Anthropic recorded the event, overlap consecutive windows by at least 2 business days so that a late-indexed event isn't dropped. To show when the view actually occurred, display `accessed_at` in the alert.